Idleness alone does not tell a Claude Managed Agents client what to do next. The session might be waiting on a tool result or approval, or it might be paused at its spending cap. The platform spells out the cause, and the action expected from the user, in a small object like this one:

```json
{"type": "requires_action", "event_ids": ["sevt_123"]}
```

A client handling the pause finds this object in the `stop_reason` field of the `session.status_idle` event.